For an introduction to Cowork from Anthropic's own staff, there is an on-demand webinar featuring Boris Cherny and Mikaela Grace. Cherny holds the title Head of Claude Code at Anthropic, while Grace works in Applied AI at the same company. The session that these two featured speakers present is titled "The Future of AI at Work: Introducing Cowork".